**Q: I assumed that once Claude Code points at our gateway, we can send its requests to whatever model the gateway offers, and that Anthropic vets the popular gateways. Right?**

Both assumptions are wrong. Anthropic doesn't support routing Claude Code to non-Claude models through any gateway. An LLM gateway, the service that sits between Claude Code and your provider, can forward to Anthropic's API or to a cloud provider, but the supported setup uses Claude models.

On vetting, Anthropic doesn't endorse, maintain, or audit third-party gateway products. Any gateway exposing a supported API format works with Claude Code, and working with it is not an endorsement from Anthropic. The gateway is infrastructure your organization operates and keeps updated.